**A progress note and a failure are both waiting**

A firmware build reported progress and then broke before the application could send either update. Each call gets only one result in a message, so both texts go into the same block, a line break apart, and the newer output sets the status:

```json
{
  "type": "tool_result",
  "tool_use_id": "toolu_01",
  "content": "Compiling.\nLink step failed.",
  "status": "failed"
}
```

This is the joining rule for late results of async tools on the Claude API. It doesn't extend to the first running result of a call, which stays unjoined.